**Viewers, Commenters and Editors in Claude Docs**

Claude Docs offers three access levels for the people a doc is shared with:

| Level | What the person can do |
|---|---|
| Viewer | Read the doc |
| Commenter | Read and comment |
| Editor | Read, edit, and comment |

None of the three includes renaming or deleting the doc. Those two actions belong only to the owner, who is the person who created it.